**Early notice that an agent event is coming**

On a Managed Agents session stream (Claude API, beta) opened with `event_deltas[]`, a client can learn an event's type and id before the finished, buffered event arrives. That notice has no content, just those two values inside an `event` field. The id ties the sequence together: any number of `event_delta` events, possibly none, share it, and normally the buffered event with that id ends the preview. An error or interrupt mid-stream is the exception, where `span.model_request_end` closes it. The opening notice has the type `event_start`.